`/opt/pw-browsers/chromium` is where Chromium is installed in cloud sandboxes of Claude Managed Agents (beta), the isolated Linux containers behind `cloud` environments. Playwright, the pre-installed browser automation library, uses this browser. The location is not on `PATH`, so a shell will not find it by a bare command name. Firefox and WebKit are not installed in these sandboxes.